A 650k-word collection of text is likely to fit within 1M tokens on Claude Opus 4.6, where that many tokens hold about 750k words, as on other models before Claude Opus 4.7. The same collection would exceed the estimate of roughly 555k words (2.5M Unicode characters) per 1M tokens that applies under newer tokenization. The difference comes from the current Claude tokenizer, introduced with Claude Opus 4.7.